**Q: We just want the standard full-page Zoom look in our web app, nothing custom. How do we wire that up?**

Use Client View, the Zoom Meeting SDK mode that opens a full-page meeting with the traditional Zoom UI. In the Embed Meetings guide of the Zoom plugin from Anthropic's knowledge-work-plugins repository, you import `{ ZoomMtg }` from `@zoom/meetingsdk` and load dependencies with `ZoomMtg.preLoadWasm()` and `ZoomMtg.prepareWebSDK()`. Next, call `ZoomMtg.init()` with a `leaveUrl` and a `success` callback, and call `ZoomMtg.join()` inside that callback.

```javascript
import { ZoomMtg } from '@zoom/meetingsdk';

ZoomMtg.preLoadWasm();
ZoomMtg.prepareWebSDK();

ZoomMtg.init({
  leaveUrl: 'https://your-app.com/meeting-ended',
  success: () => {
    ZoomMtg.join({
      sdkKey: SDK_KEY,
      signature: signature,
      meetingNumber: '123456789',
      passWord: 'password',
      userName: 'John Doe',
      userEmail: 'john@example.com',
      success: (res) => {
        console.log('Joined meeting', res);
      },
      error: (err) => {
        console.error('Join error', err);
      }
    });
  }
});
```